Every night a developer's agent works through a backlog of dependency upgrades with nobody watching. The loop sends many requests to the Claude API, and he wants the model to know how much room it has for the whole job. His per-response `max_tokens` doesn't do that, since it applies to one response and the model never sees it.

A task budget on Claude Platform fits this case. It is one token allowance shared by every request in the agent loop, and the model sees it counting down, so it can pace its work across the run. Task budgets suit unattended loops like this one.

A task budget is a signal, meaning a count the model sees but nothing enforces. He should pair it with a stop enforced by his code, such as a task timeout, because a signal alone doesn't hold when a call stalls.